**Q: I thought only Maintainers could run MCP groups. I'm not one yet, so should I wait?**

There is no need to wait for that. Leading a working group or interest group in the Model Context Protocol (MCP) project does not require Maintainer status. The status you must hold is at least Member, alongside other requirements such as sustained engagement with the group's scope. Time spent leading also counts toward advancement to Maintainer. One practical limit applies while you are not a Maintainer: as a Lead, or as a Facilitator in an interest group, you work with a Maintainer when merge decisions come up.